**Why did Claude ask for approval before my MCP App opened?**

*The user clicked my app on the Artifacts page themselves, so I expected my UI to appear right away. Instead a tester got an approval prompt. Bug?*

That is expected behavior. Even when a user opens an MCP App from an entry point such as the Artifacts page, Claude can request approval before the view (the rendered instance of your UI) opens. Don't design on the assumption that your view is the first thing on screen.

Whether the prompt appears can depend on two settings: the tool's permission, for example **Needs approval**, and the permission setting of the conversation.